**I already set budgets on Managed Agents sessions. Is the syntax different for a scheduled deployment? Python, if possible.**

It's the same object. In Claude Managed Agents (beta), a deployment's `budget` has `type` set to `limit` and a `max_list_cost` holding `amount` and `currency`. The `amount` is a string in cents, so `"500"` is $5, and `USD` is the only currency. This Python example caps each run's session at $12:

```python
deployment = client.beta.deployments.create(
    name="Nightly triage",
    agent=agent.id,
    environment_id=environment.id,
    async_tools={"type": "enabled"},
    budget={"type": "limit", "max_list_cost": {"amount": "1200", "currency": "USD"}},
    initial_events=[
        {
            "type": "user.message",
            "content": [{"type": "text", "text": "Run the nightly triage."}],
        },
    ],
    schedule={
        "type": "cron",
        "expression": "0 22 * * *",
        "timezone": "America/Los_Angeles",
    },
)
```

The cap is copied onto each session at fire time, and from then on that session behaves exactly like any other budgeted session.